`settings.read` is a hook that Claude Code mods can use to work with settings. Claude Code 2.1.304 (October 19, 2026) changed these hooks so that they receive each settings layer and rewrite the merged settings. The change lets a managed mod turn an organization's setting into a ceiling. One setting this covers is `cleanupPeriodDays`, the value that the retention sweep uses.